Olu maintains a research agent that reaches several external tools. One tool's credential seems to have vanished, and he needs to know whether it was set aside, removed for good, or never added in the first place.

The Compliance API activity feed, `GET /v1/compliance/activities`, distinguishes these events. On the Claude API platform, vaults are workspace-scoped containers storing the credentials that agents use for external tools, and three activity types follow a credential's life:

- `platform_vault_credential_created`: a credential was added to a vault.
- `platform_vault_credential_archived`: a credential was archived.
- `platform_vault_credential_deleted`: a credential was permanently deleted.

Olu passes all three as `activity_types[]` values and looks for his `credential_id`. He should also check `platform_vault_archived` and `platform_vault_deleted`, because archiving or deleting a whole vault archives or deletes the credentials stored in it.